**`Refusing to send:` in cross-session messaging**

This refusal comes from a check Claude Code runs before writing a cross-session message to another of your sessions on the same machine. It verifies that the target's inbox socket is the endpoint the message was addressed to. A failed check stops the send, and the target receives nothing. For a message Claude sends, the sending session's tool result shows:

```text
Failed to send to api-worker: Refusing to send: reply target is a symlink
```

Usually you don't need to act, since the check kept the message from reaching the wrong endpoint.